End-to-end confirmation of a scheduled Security posture integration begins with a real change: someone attests to a security control, which is one recommended setting or practice. The read loop, the code that pages through `GET /v1/compliance/activities` in Anthropic's Compliance API, is then run again and again until it stores the resulting `org_security_control_attestation_updated` activity. More than one run may be needed, because these activities can become queryable later than the Activity Feed's usual 1-minute indexing lag. The loop authenticates with a Compliance Access Key that covers the organization and has the `read:compliance_activities` or `read:org_audit` scope.